`--profile` is an `ant` CLI flag that selects a profile, a named configuration file, and it departs from the Anthropic SDK's usual credential precedence order. In that order, `ANTHROPIC_API_KEY` and `ANTHROPIC_AUTH_TOKEN` rank ahead of profiles. With the latest version of `ant`, however, API requests that use a profile passed through `--profile` ignore three variables: `ANTHROPIC_API_KEY`, `ANTHROPIC_AUTH_TOKEN` and `ANTHROPIC_BASE_URL`.